Moving a reference document behind a tool or skill cuts Claude API cost when that large document would otherwise sit in every prompt, because the model fetches only the parts it asks for. Skip this lever when each call needs most of the document rather than one part. Also skip it when your eval shows misses on cases that hinge on rules the model has to go looking for.